A store discount, a coupon or a card discount does not have to be given up in exchange for a reward, according to the Claude marketplace listing for the Paybooc plugin. Rewards are described there as stacking with all three kinds of reduction for extra savings. Whether a purchase is eligible, and how the payout works, depends on partner terms. The program in question is Paybooc Shopping Rewards.